Three choices define a low-cost helper for a Claude Managed Agents (beta) coordinator: a smaller model from the current generation, a `system` prompt limited to one narrow job, and no tools beyond the necessary ones. A read-only researcher on `claude-haiku-5-5`, for instance, might enable just `read`, `glob`, `grep`, `web_fetch` and `web_search`. After creating it with `client.beta.agents.create(...)` in Python and storing it as `worker`, put `worker.id` in the coordinator's roster alongside `{"type": "self"}`.

```python
multiagent={"type": "multiagent_20261001",
            "subagents": {"type": "enabled", "predefined_agents": [worker.id, {"type": "self"}],
                          "inline_agents": {"type": "disabled"}},
            "workflows": {"type": "enabled", "predefined_agents": [worker.id],
                          "inline_agents": {"type": "disabled"}}}
```